The Zoom plugin is a partner-built Claude plugin in Anthropic's knowledge-work-plugins repository, made for planning, building and debugging Zoom integrations. Its team-chat skill includes a deployment troubleshooting guide, and one heading in that guide is "Works Locally, Fails in Prod". Four causes appear under it for a Zoom Team Chat integration: DNS/HTTPS misconfiguration, blocked outbound calls from your environment, missing environment variables or secrets, and the wrong env file being loaded at runtime.